**`sources.instructions` in `anthropic_beta_claude_tag_slack_channel`**

`sources.instructions` is a read-only list in the Anthropic Terraform provider's `anthropic_beta_claude_tag_slack_channel` data source, which reads a Slack channel set up for Claude Tag. It holds every settings level that contributes text to the channel's `instructions`, broadest first, in the order the text is joined. When no level contributes, the list is empty. Its entries use the same six read-only nested attributes as `sources.guest_policy` and `sources.environment_id`:

```
default
slack_channel
slack_default
slack_grid_channel
slack_parent_channel
slack_workspace
```

The provider (`anthropics/anthropic`) is in public beta.